The developer of a property-maintenance dispatch app wants to update an AWS KMS key's policy today for a workspace that will be created next week, but she has no identifiers to put in it.

On Claude Platform on AWS, a workspace receives its compartment ID and ARN only at creation. When the policy of a customer-managed encryption key (CMEK) lists specific workspaces, the order is:

1. Create the workspace without the key.
2. Edit the key policy, adding the workspace to whichever lists it has: the compartment ID in the `StringEquals` entry, and the workspace ARN in each `aws:SourceArn` array.
3. Attach the key, which is permanent.

The ARN uses the workspace ID that starts with `wrkspc_`:

```text
arn:aws:aws-external-anthropic:<REGION>:<AWS_ACCOUNT_ID>:workspace/<WORKSPACE_ID>
```

Workspaces already using the key must stay in each list.